A consultant is teaching Claude one task that clients carry out in several different frameworks. His draft explains every option in full in a single file, so a request about one framework would drag in all the others.

The skill-creator skill in Anthropic's financial-services GitHub repository gives a key principle for this case. It belongs to progressive disclosure, the approach in which a skill (a package that extends Claude) loads content in stages to manage context. When a skill supports multiple variations, frameworks or options, its main file, SKILL.md, should keep only the core workflow and the selection guidance. Variant-specific details, namely patterns, examples and configuration, move into separate reference files.

He restructures accordingly. SKILL.md keeps the steps that all clients share and the guidance on choosing a framework, while each framework's configuration and examples go into a reference file of their own.